**A form asks for an attachment: the dependable route**

During a web task, Claude may reach a form with a field for an attachment. Driving the native file chooser is the less reliable way to fill it. The browser use tool on the Claude API offers an alternative that puts the files on the `<input type="file">` element itself, named `file_upload`. You have to enable it in `configs`, and you should do so only once your application keeps task files in their own allowlisted directory, resolves every requested path (symlinks and `..` segments included), and rejects whatever falls outside that directory.